Priya builds a research assistant for a gardening magazine as a Managed Agents agent on Amazon Bedrock, defined with the Anthropic Terraform provider's `anthropic_beta_bedrock_agent` resource. She wants to decide where the agent may pick up the links that it opens. The setting for this is `tools.agent_toolset_20260401.configs.web_fetch.url_sources`, which controls which sources contribute URLs that the `web_fetch` tool may fetch. It has three optional attributes: `client_tool_results` for custom tools' results, `server_tool_results` for the results of `web_search` and `web_fetch`, and `user_input` for links in the text of user messages. Leaving `url_sources` out allows every source. Priya keeps search results and turns off the other two:

```terraform
tools = [{
  agent_toolset_20260401 = {
    configs = {
      web_fetch = {
        url_sources = {
          client_tool_results = { none = {} }
          server_tool_results = { all = {} }
          user_input          = { none = {} }
        }
      }
    }
  }
}]
```

The provider is in public beta, so breaking changes may require configuration updates.